**Pointing at another agent, pointing at oneself**

How does a lead in a Claude Managed Agents (beta) multiagent session distinguish "a different agent" from "another instance of me"? A different agent is referenced by the ID returned when it was created, such as `worker.id` in the Python SDK. Another instance of the lead, with the same model, system prompt and tools but no ability to delegate further, is written `{"type": "self"}`. Both go side by side into the `predefined_agents` list under `subagents` in the `multiagent_20261001` configuration:

```python
"subagents": {"type": "enabled", "predefined_agents": [worker.id, {"type": "self"}]}
```